# Credential errors in Claude Code with Claude Models on Google Cloud (Anthropic managed)

Claude Models on Google Cloud (Anthropic managed) is the Claude API run by Anthropic and reached through a Google Cloud project, so Claude Code uses Google Cloud credentials for it. Setup creates Application Default Credentials in one of two ways. A person with a Google account runs `gcloud auth application-default login`. A shell or CI job that uses a service account sets `GOOGLE_APPLICATION_CREDENTIALS` to the path of a key file. While that variable is set, Claude Code reads the file it names and ignores what the `gcloud` command saves, so Google account users unset it.

Three error messages lead back to this setup step. `Could not load Google Cloud credentials` is resolved by repeating it, with a new key if you use a key file. `Google Cloud credentials expired or invalid` gets the same treatment when its message tells you to refresh your Google Cloud credentials, and a service account again needs a new key.

`Google Cloud authentication failed` also begins with that refresh, but it can have other causes. If the error survives fresh credentials, four things remain to check: the project, the workspace ID, the IAM role, and the service. The last two are checked on the project shown in the `GCP project` line of `/status`. The Google account or service account running Claude Code must hold `roles/claude.user` or `roles/claude.admin` there, and the `claude.googleapis.com` service must be enabled there. You can ask a project admin to grant the role or enable the service.